**One or two ink colors for a T-shirt print**

A small print shop takes orders through an assistant backed by a Model Context Protocol (MCP) server. Customers may choose one or two inks. The press software identifies inks by hex code, while customers think in color names. The owner's nephew, who writes the server, wants a finished field for that question.

In an MCP `elicitation/create` form, a labeled pick-many field is a `TitledMultiSelectEnumSchema`. Under schema version 2026-07-28 it is written this way:

```json
{
  "type": "array",
  "title": "Color Selection",
  "description": "Choose your favorite colors",
  "minItems": 1,
  "maxItems": 2,
  "items": {
    "anyOf": [
      { "const": "#FF0000", "title": "Red" },
      { "const": "#00FF00", "title": "Green" },
      { "const": "#0000FF", "title": "Blue" }
    ]
  },
  "default": ["#FF0000", "#00FF00"]
}
```

`minItems` and `maxItems` bound the selection at one to two inks. Each `const` is an enum value and each option's `title` is its label. The `default` array names red and green by their hex codes.